A technical writer who keeps a documentation site has just installed an advisor plugin for Claude Code. He is now looking at an empty prompt and is unsure what to type to get it working.

Claude Code Setup's automation recommender, the part of the plugin that analyzes a codebase and suggests Claude Code automations, is invoked with ordinary prompts. Its listing in the Claude marketplace offers these examples:

```
recommend automations for this project
```

```
help me set up Claude Code
```

```
what hooks should I use?
```

The first two are general requests, and the third names one category, hooks. After the writer enters a prompt like these, Claude Code Setup analyzes his site's codebase and returns its recommendations without modifying his files.